It is a first-year analyst's second month at a bank, and his to-do list holds four kinds of output: documents for a live deal, a short company summary, slides for a client meeting and a model of two companies combining. He wonders whether one tool for Claude is meant for all of them.

The Investment Banking plugin for Claude is aimed at that list. Its Claude marketplace listing says it is used to "Build deal materials, strip profiles, pitch decks, and merger models for investment banking workflows." His deal documents are deal materials, his company summary is a strip profile, his slides are a pitch deck, and his combination model is a merger model. He adds the plugin through the listing's "Add to Claude" link and makes requests in plain language, as in the listing's example "Run an accretion/dilution analysis for a $5B all-stock acquisition".